**Tracing a bucket-named policy back to its Terraform resource**

An IAM policy called `anthropic-efs-transcripts-<bucket_name>` or `anthropic-efs-review-<bucket_name>` belongs to one of two Enterprise Frontier Safeguards (EFS) roles, transcripts or review, each named `anthropic-efs-<role_digest>-<role>`. The pair depends on the bucket policy and on the five roles for retained data. That dependency has a consequence for teardown: a destroy of the five also removes both of them. In the Amazon S3 Terraform setup file, whose published copy is for review only, the pair has a resource of its own, `aws_iam_role.transcripts_and_review`.